While preparing a retrospective, a security lead named Jonah wants to show how long each vulnerability stayed open and who waved off the false alarms. His findings are all present with their notes, yet he can't find the original discovery dates or the names.

Those details did not come along when his project moved to the new experience of Claude Security, the scanner in beta for Claude Enterprise plans whose earlier version was retired on November 23, 2026. Findings came with their status, and dismissed or fixed findings kept their note. The owner, members and sharing came too where possible.

Five things were not copied: scan history, the scan schedule, links to fix pull requests, the date a finding was first found, and who dismissed it. Jonah can report statuses and notes from the moved project, but any original dates or names must come from records he kept elsewhere.